Between the moment a URL finishes streaming and the moment page content shows up, a Claude Messages API stream pauses. The gap is the time spent retrieving the content at that URL. Once retrieval ends, the results arrive as a further event in the same stream, and Claude picks its answer back up. This pause is normal behavior for a request that has streaming turned on and uses the web fetch tool, `web_fetch`.